A video rendering company calls the Claude API from scattered places: a captioning worker on bare-metal machines, a scheduler on virtual machines, and a newer Kubernetes cluster where nobody has installed SPIRE. The developer wants to know which of these can authenticate with a workload identity.

Anthropic's Workload Identity Federation (WIF) with SPIRE, the reference implementation of the SPIFFE identity standard, applies anywhere SPIRE Agent runs. That covers Kubernetes pods, virtual machines and bare-metal hosts. The captioning worker and the scheduler qualify once the agent runs on their hosts and they can fetch JWT-SVIDs, the signed tokens that SPIRE issues.

The cluster without SPIRE has another route. WIF with Kubernetes lets it authenticate using the cluster's native projected service-account tokens instead.